**Test-split artifacts and judge notes: embed or link?**

*Claude API hillclimb, extra results page beyond `report.html`. Test cases produce output artifacts and judge explanations. Collapsed embed OK?*

Link them. For cases in the test split (the held-out set), three kinds of material may appear only as links to their files: transcripts, artifacts and judge explanations, the last being the grader's written reasoning. None of them is quoted or embedded, and a collapsed block still counts as embedding, since the content sits inside the page. The rule also covers reading: the session that proposes the hillclimb's changes never opens those files. Each link target must be a regular file that resolves inside the flow directory, with no symlink, no `..`, no absolute path and no URL.